**I've been looking at the Sitelas plugin in the Claude marketplace, and I'm a bit nervous. If I describe a website to it, it puts the thing online right away without checking with me, doesn't it?**

No. The Sitelas listing says that publishing happens on your approval. The sequence it describes starts with you: you describe the site that you want. Sitelas then designs the site, writes it and hosts it, and it publishes the site when you approve. The listing's own wording is "Describe a site and Sitelas designs, writes, hosts and publishes it on your approval." So by the listing's account, the description is your input, the design, writing and hosting are the plugin's work, and going live depends on your go-ahead.